**If unmarshaling into an Anthropic Go SDK params struct returns a nil error, the data survived intact, right?**

Not necessarily. Parameter types, the ones with `Param` in their names such as `MessageNewParams` and `ToolUnionParam`, are designed for outgoing requests only. They marshal to JSON correctly, but round-trip deserialization isn't fully supported. Unmarshal JSON into one, marshal it back, and values can vanish with no error reported. The losses include keys that the struct doesn't define, unknown variants of most unions, and explicit nulls on fields whose type isn't `param.Opt[T]`. To avoid that, attach the original bytes with `param.SetJSON`, available in SDK v1.20.0 or later, after `UnmarshalJSON` fills the fields. For a value that is itself a union, call `param.SetJSON` alone.